While reviewing a colleague's pull request, a site reliability engineer notices that the Terraform code reads Claude Tag's Slack workspaces but lists no beta flag. He wonders whether the request is missing a required header value.

Nothing needs adding for the Claude Tag beta value. In the Anthropic Terraform provider, which is in public beta, the data source `anthropic_beta_claude_tag_slack_workspaces` always sends `experimental-claude-tag-2026-10-21` in the `anthropic-beta` header, whether or not the configuration mentions it.

The data source also has an optional `betas` argument, a list of strings. Values placed there are sent in addition to `experimental-claude-tag-2026-10-21` and in addition to the `betas` set on the provider itself. The header therefore combines three contributions: the value that is always sent, the provider's `betas`, and the data source's `betas`. His colleague only needs the argument when some further value has to go out with this data source.